A complex task can be handed to an AI model as a series of separate prompts, where one prompt covers one stage and passes its output on to the instruction that follows. By its nature this cannot fit inside one prompt, so it is usually set up through workflows or programmatically; typing in each prompt by hand once the previous response arrives is also possible. Anthropic's November 10, 2025 article "Best practices for prompt engineering for 2026" calls this technique prompt chaining.